A consultant who advises cement and steel makers uses Claude every day. A client has asked her about getting its climate work certified, and she wants to know whether a certification company offers something she can add to Claude.

Isometric does. It is listed as a plugin in the Claude marketplace at claude.com/marketplace/plugins/isometric, under the tagline "Agentic certification for the industrial economy." The listing describes Isometric as a certification platform whose AI agents work alongside human verifiers.

To get it, she opens the Isometric listing and selects "Add to Claude", which opens in a new tab. Before doing so, she can read the names of the plugin's 13 tools on the same page, among them `protocols_list` and `isometric_docs_list`.